**Who makes the CA, and who makes the server certificate?**

Those two questions identify your certificate path when you deploy a Claude Enterprise MCP tunnel with Docker Compose.

| Creates the certificate authority (CA) | Issues the proxy's certificate | Option |
| --- | --- | --- |
| Setup component | Setup component | Setup token |
| You, with files placed in `data/own-ca` | Setup component | Your own CA |
| You | You, with no setup component running | Your own server certificate |

The first row relies on an Owner's token and the beta tunnel certificate API. If you land on the second or third row while a setup token exists for the tunnel, your first tasks are revoking that token and checking which CAs the tunnel lists.